"We're on Foundry" is all a construction client told the contractor building its cost-estimating agent. Measuring quantities from blueprints takes minutes, and the agent should keep answering site managers while that runs. The contractor can't pick a model until she knows one more detail.

Async tools on the Messages API handle the slow call by answering it with a `tool_result` block whose `status` is `"running"`. On Microsoft Foundry, model support depends on hosting. Hosted on Anthropic matches the Claude API's 14 models, which include the Claude Fable and Claude Mythos 5.2, 5.1 and 5 models and Claude Opus 5.6.

Hosted on Azure lists only 7: Claude Opus 5.5, 5 and 4.8; Claude Sonnet 5.6, 5.5 and 5; and Claude Haiku 5.5. All 7 are also on the Anthropic-hosted list, so any of them works under either hosting.